Some organizations run an LLM gateway (a proxy that carries Claude Code's model requests) that needs more than a credential: it expects a tenant identifier, a routing key, or a similar custom header to route or tag each request. Claude Code takes such headers as `Name: Value` pairs, each on its own line, from the `ANTHROPIC_CUSTOM_HEADERS` environment variable. To send `X-Org-Route: prod` from a PowerShell session:

```powershell
$env:ANTHROPIC_CUSTOM_HEADERS = "X-Org-Route: prod"
```

The equivalent for a Bash or Zsh shell:

```bash
export ANTHROPIC_CUSTOM_HEADERS="X-Org-Route: prod"
```